**Registering Claude apps gateway as an OAuth client**

Claude apps gateway is registered in the identity provider (IdP) as a new OpenID Connect (OIDC) web application, which lets Claude Code developers sign in with SSO. Decide the gateway's hostname first, because the redirect URI must match it:

```text
https://claude-gateway.<your-domain>/oauth/callback
```

The host in that URI is the same value set as `listen.public_url` in `gateway.yaml`. Note the `client_id` and `client_secret` that belong to the application.